Two partners at a small advisory firm disagree about a client's prospects. One expects sales to keep surging and the other expects them to cool, and both want the valuation to reflect their view.

Anthropic's `dcf-model` skill, found in the model-builder plugin of its financial-services GitHub repository, handles this with a time profile and three scenarios for its discounted cash flow (DCF) models. Years 1-2 carry higher growth to reflect near-term visibility. Years 3-4 moderate gradually toward the industry average. From year 5 on, growth approaches the terminal growth rate, the rate applied after the forecast ends.

The skill models a conservative Bear case (e.g., 8-12% growth), a most-likely Base case (e.g., 12-16%) and an optimistic Bull case (e.g., 16-20%). Those ranges are examples. The cautious partner can look to the Bear case and the confident one to the Bull case.